Late on a Friday, a site reliability engineer named Oksana watched her nightly configuration job fail. The call that updates her company's default Claude Code settings had returned `503`, and she could not tell whether the change had gone through or whether sending it again might cause trouble.

The job calls `POST /v1/organizations/claude_code/managed_settings/rbac_group_default`, the Claude API endpoint that sets, replaces or clears the default Claude Code managed settings. For this endpoint, a write that returns `503` may have applied, so Oksana cannot treat the status as proof that nothing changed. Retrying the write is safe, which means her job can resend the same request after a `503`.

The retry carries the same requirements as the first attempt: an organization-level Admin API key with the `write:claude_code_managed_settings` scope and the header `anthropic-beta: ce-claude-code-managed-settings-2026-10-06`. The Claude Code Managed Settings API is in beta for Claude Enterprise organizations only.